A developer whose AWS access comes through SSO or `credential_process` can use it to sign Claude Platform on AWS requests with SigV4, since both are covered by the shared config file `~/.aws/config`. Credentials can also sit in the shared credentials file `~/.aws/credentials`, or in the environment as `AWS_ACCESS_KEY_ID`, `AWS_SECRET_ACCESS_KEY` and `AWS_SESSION_TOKEN`. The method chosen has to be one the SDK supports. These environment and file sources all belong to the AWS default credential provider chain.